**`clear_tool_uses_20250919` on the Claude API**

`clear_tool_uses_20250919` is the context editing edit that removes older tool results from a conversation and leaves a short placeholder for each. It is a beta feature, enabled in the Python SDK through `client.beta.messages.create` with the `context-management-2025-06-27` beta. The call below triggers at 150,000 input tokens and keeps one tool use. `MODEL`, `TOOLS` and `messages` hold your model ID, tool definitions and conversation.

```python
response = client.beta.messages.create(
    model=MODEL,
    max_tokens=2048,
    tools=TOOLS,
    messages=messages,
    betas=["context-management-2025-06-27"],
    context_management={
        "edits": [
            {
                "type": "clear_tool_uses_20250919",
                "trigger": {"type": "input_tokens", "value": 150_000},
                "keep": {"type": "tool_uses", "value": 1},
            },
        ]
    },
)
```

Each clear invalidates the prompt cache from the edited point forward.